A score of 96.3% of available marks, against 93.2% for Claude Opus 5, came with 39% fewer output tokens and first place among eight models. An unusually regular pattern in the winning model's initial calculation led it back to the original timestamps, where it identified rounding and then repeated the comparison at full precision. The model was Claude Opus 5.5, and the test was Optiver's market-data evaluation of trade messages drawn from several data feeds.